**Pairing Session: Tightening a Product Help Bot Built on Claude**

Dana had built a help bot on the Claude API and asked Ravi to look over her prompt.

**Dana:** I want answers that look alike and rest on the same facts. My prompt says "be concise, well organized and accurate."

**Ravi:** Those are two goals, and each has its own technique. For appearance, put an example of the output you want in the prompt. Anthropic describes that as more effective than abstract instructions, and "be concise" is abstract.

**Dana:** Must the example be a finished answer?

**Ravi:** It can be an XML template whose placeholder text says what goes in each tag, including length and style. Anthropic's competitor-analysis prompt has lines like these:

```text
<overview>A 50-word summary.</overview>
<strengths>- Bullet points</strengths>
<strategy>A 30-word strategic response.</strategy>
```

**Dana:** That covers shape. What about the facts?

**Ravi:** A chatbot needs consistent context, which calls for retrieval. You ground Claude's responses in a fixed information set, and for you that means your help articles supplied in the prompt as a knowledge base.

**Dana:** How would I see which article an answer drew on?

**Ravi:** Combine retrieval with a fixed response format that asks for it:

```text
<response>
  <kb_entry>Knowledge base entry used</kb_entry>
  <answer>Your response</answer>
</response>
```

In Anthropic's IT support example, the sample reply to a forgotten-password question puts "1: Reset Active Directory password" in `<kb_entry>`. That is the entry's ID and title, and the answer follows the steps in that entry.

**Dana:** One of my endpoints needs JSON that follows a schema.

**Ravi:** Use structured outputs there, on a model that supports them, unless you need more flexibility than a schema allows.